Preparing to update the firm's negotiating positions, a practice head wants to see how several past deals came out, though each lives in a separate client folder. The employment-legal plugin in Anthropic's claude-for-legal repository allows this under two conditions. The `Cross-matter context:` flag in the practice-level CLAUDE.md, which is `off` by default, has to be `on`. The user must also ask explicitly. The matter-workspace skill gives this sample request: "compare our position on liability caps across the last five vendor matters". Turning the flag on does not change everyday loading. Even when it is `on`, the default is to load only the active matter, meaning the one named on the `Active matter:` line, unless the user asks for a cross-matter view. The practice head therefore has to request the comparison in so many words.